**Reading the result of a Plugin upload**

After a Claude Enterprise organization uploads a Plugin, the response tells the caller what was made: the Plugin's `id` and `name`, the `marketplace_id` it lives in, its newest version in `latest_version_id`, and an RFC 3339 `created_at`. Details of the version served to members in claude.ai come in `description`, `display_name`, `components` and `content_scan`. A null `content_scan` means no scan has been done on that version, and null `components` means its contents were not enumerated. This is the Plugin object (`type: "plugin"`) from the Plugins API's Create Plugin, `POST /v1/organizations/plugins`.